Marketing agencies and brands that practice generative engine optimization (GEO) are the stated audience for a Claude marketplace plugin that measures brand appearance in AI-generated answers. The plugin is named OpenLens, and its listing states the audience in one line: "Built for marketing agencies and brands doing generative engine optimization (GEO)."